**Q: I want an alert whenever one of Claude's tool calls blows up in Claude Code. Is there a hook for that?**

Yes, use the `PostToolUseFailure` hook event. Hooks are handlers, such as shell commands or HTTP endpoints, that Claude Code runs automatically at set points in a session. `PostToolUseFailure` runs when a tool that had already started executing fails. Two cases count as a failure: the tool threw an error, or an MCP tool returned an error result.

Sending alerts is one of its intended uses, along with logging failures and giving Claude corrective feedback. It only covers tools that actually began running. A call rejected beforehand, for example by input validation or a permission denial, won't trigger it.